**Q: Does Claude Fable 5 just ship code at Base44 with nobody checking it?**

No. In the workflow described in Anthropic's July 2026 customer story, Claude Fable 5 executed the complex tasks, and the team of Yoav Orlev, Base44's Head of Product, reviewed, tested, and approved the code before shipping it. What changed was who carried out the work. Before Claude Fable 5, jobs such as rebuilding Base44's system prompt or changing its native mobile infrastructure had to wait for the top three engineers or a specialist to free up. On the system prompt rebuild, for instance, the model returned 90% to 95% of what was needed, and the team measured the changes with its A/B testing infrastructure before shipping.